**Q: We get Claude through Amazon Bedrock. Am I right that self-hosted Managed Agents can send its model calls there instead of straight to Anthropic?**

That's right. In self-hosted Claude Managed Agents, announced in private beta in November 2026, the customer chooses where model requests go. Anthropic lists three kinds of destination. Requests can go to Anthropic directly. They can go to your cloud provider, meaning Amazon Bedrock, Google's Agent Platform, or Microsoft Foundry. Or they can go to your own gateway. A team that already uses Bedrock can therefore run the Managed Agents service in its own environment and direct the requests to Claude through Bedrock.